**`otlp_headers_change` in the Claude Compliance API**

`otlp_headers_change` is an optional field on the `org_office_agents_otlp_settings_updated` activity, which `GET /v1/compliance/activities` returns when an organization's Office agents OpenTelemetry monitoring export settings are updated. It reports what happened to the export headers and takes the value `"set"`, `"cleared"` or `"unspecified"`. It is null when the update neither set nor cleared the headers. Any non-empty submission is recorded as `"set"`, even one that resubmits an unchanged value. The activity never includes the header values.